A pet-care advice app splits its traffic between two Claude models to compare answers. One group of chats works, while the other fails at the moment the app appends an operator note with `"role": "system"` to `messages`. The developer suspects a forgotten beta header.

No header is missing. Mid-conversation system messages, which are operator instructions placed inside `messages`, are available only on some Claude models. Any other model returns HTTP 400 with the error `role 'system' is not supported on this model`. Where a model does support them, the regular Python SDK call is enough:

```python
response = client.messages.create(
    model=MODEL_ID,  # must support mid-conversation system messages
    max_tokens=16000,
    messages=history + [
        {"role": "user", "content": user_message},
        {"role": "system", "content": "Terse mode enabled - keep responses under 40 words."},
    ],
)
```

The app needs to send such entries only to the model that accepts them.